**To list all of a Zoom meeting's polls and create several in one go, `meeting:read:poll` and `meeting:write:poll` are the scopes listed for those calls too, aren't they?**

No, both operations have scopes of their own. According to the granular OAuth scopes reference in the partner-built Zoom plugin (anthropics/knowledge-work-plugins), "List meeting polls" is mapped to `meeting:read:list_polls`, and "Perform batch poll creation" is mapped to `meeting:write:batch_polls`. The two scopes you named belong to "Get a meeting poll" and "Create a meeting poll". The list and batch scopes each come with `:admin` and `:master` variants as well:

```
meeting:read:list_polls
meeting:read:list_polls:admin
meeting:read:list_polls:master
meeting:write:batch_polls
meeting:write:batch_polls:admin
meeting:write:batch_polls:master
```